To see how requests are routed in Zip, a procurement platform, a user can have Claude inspect the workflow configurations and intake forms there. From Claude it is also possible to search the catalog or browse company settings such as departments, locations, categories and GL accounts, meaning general ledger accounts. Both abilities belong to the Zip plugin in the Claude Marketplace.